# Maintenance checklist: reviewing your MCP servers in Claude Code

Every Model Context Protocol (MCP) server goes through the same stages in the Claude Code CLI. You add it with `claude mcp add`, verify it with `claude mcp list`, and use it in a session, with an extra step such as a browser sign-in for some servers. The last stage, removal with `claude mcp remove`, is optional. It still matters, because a connected server loads its tool names and server instructions into each session and so takes up room in Claude's context window.

**List what you have.**

```bash
claude mcp list
```

**Inspect servers whose tools didn't load.** The status `! Connected · tools fetch failed` describes a server that connected but was unable to list its tools. Before deciding what to do with it, read the error detail from `claude mcp get <name>`.

**Follow up on blocked servers.** Claude Code won't connect to a server marked `✘ Blocked by enterprise managed policy`, because one of your organization's policies blocks it. Ask your administrator which policy applies.

**Remove what you've stopped using.** Pass the name the server was registered under:

```bash
claude mcp remove claude-code-docs
```

**Read the confirmation.** For this example Claude Code prints:

```text
Removed MCP server "claude-code-docs" from local config
```

A `File modified:` line accompanies the message and shows which file was updated.